Outcomes, the rubric-graded targets that a session iterates toward in Claude Managed Agents (beta), work with twenty model IDs. The Fable and Mythos entries are `claude-fable-5-2`, `claude-fable-5-1`, `claude-fable-5`, `claude-mythos-5-2`, `claude-mythos-5-1`, `claude-mythos-5` and `claude-mythos-preview`. The Opus entries are `claude-opus-5-6`, `claude-opus-5-5`, `claude-opus-5`, `claude-opus-4-8`, `claude-opus-4-7`, `claude-opus-4-6` and `claude-opus-4-5-20251101`. Sonnet is covered by `claude-sonnet-5-6`, `claude-sonnet-5-5`, `claude-sonnet-5` and `claude-sonnet-4-6`, and Haiku by `claude-haiku-5-5` and `claude-haiku-4-5-20251001`.